**I'm planning our cutover to a new EFS workspace. Can I flip production over the moment the first object hits the bucket?**

Wait 10 more minutes. On Claude Models on Google Cloud (Anthropic managed), a new workspace with the Enterprise Frontier Safeguards (EFS) beta should receive nothing but test requests until 10 minutes after the first new object arrives under `safeguards-data/slab/` in your organization's folder of the bucket. The clock starts at that object's arrival, and saving the settings doesn't start it. Your real traffic stays on your existing workspaces until the 10 minutes are up. This signal doesn't hold if another workspace already sends data to the same bucket. In that situation, ask your Anthropic account team before you send real traffic.